**Part 3 of the law-student cold-start interview: strong and weak areas**

Part 3 of `/law-student:cold-start-interview`, in Anthropic's claude-for-legal law-student plugin, runs about 1 minute and asks three questions: "What comes easy?", "What's hard?" and "What do you keep not studying?" Of the last, the skill says: "Everyone has one. That's the thing to drill." The answers go to `/law-student:study-plan` and `/law-student:bar-prep-questions`, where weak areas and avoided subjects receive more scheduled time and more drill sessions than strong ones.